**For a custom tool call in a Claude Managed Agents session with async tools, can I tell from the call ID whether the result on the stream is the one I sent?**

Only in one direction. With async tools (Managed Agents beta; the agent calls tools from its own scripts), the server or a script can also write a `user.custom_tool_result`. Each call gets at most one result event on the stream of the thread that made it, so you won't see competing results there.

Timing settles the first case: a result that shows up before you have sent yours was written by someone else. When the result shows up after you sent yours, the call ID does not reveal the author, so a matching ID doesn't prove that it's yours.